# Test plan: error handling in an organization webhooks client

An internal HTTP client wraps the Admin API routes under `/v1/organizations/webhooks`, which manage organization webhooks (beta, Claude API). These are URLs where Anthropic sends events about your organization. The cases below confirm that the client surfaces each refusal usefully. Every case sends `anthropic-beta: webhooks-2026-10-07` unless it says otherwise.

| # | Setup | Expected status | What the client should show |
| --- | --- | --- | --- |
| 1 | List endpoints with the beta header removed | `404` | A hint to check the header |
| 2 | List endpoints with a kind of credential that these routes don't accept | `404` | A hint to check the credential |
| 3 | Create an endpoint with a personal key whose account has the `developer` role | `403` | The permission named in the error |
| 4 | Create an endpoint with no event types | `400` | The message explaining the problem |
| 5 | Send a `url` that violates the endpoint field rules | `400` | The message explaining the problem |
| 6 | Put an unaccepted type in `enabled_events` | `400` | The accepted types listed in the message |
| 7 | Update an enabled endpoint's `url` to match another enabled endpoint | `409` | A note that the URL is in use |

Cases 1 and 2 share a status, so the client can't tell them apart from the code alone, and its hint has to cover both. Case 3 is different in kind: the credential type is accepted, but the account's organization role falls short, because creating an endpoint takes `admin`.

For cases 3 to 6, assert that the API's error message reaches the caller unchanged. It holds the missing permission, the input fault or the valid event types.